The quarterly payment section of the tax-season-organizer skill, in Anthropic's Small Business plugin, takes total estimated liability, subtracts payments already made, and divides the remainder by the quarters still ahead. It then states the dollar amount due and the due date. If a quarter was missed, the skill gives it a catch-up line of its own, kept separate from the next payment. The resulting summary is for review by the owner's accountant.